**Why an Admin API key gets a 403 when changing Google project data controls**

A `403` error comes back when an Admin API key is used to change a Google Cloud project's encryption key or storage controls through the Claude API. The beta Update Google-Managed Project Data Controls endpoint requires a credential tied to a user or service account. One option is an organization-scoped API key whose owner holds a role allowed to update the controls, such as `admin`, `owner` or `primary_owner`. The other is an OAuth access token carrying the `org:admin` scope. Anthropic's example call sends its credential as a bearer value in the `Authorization` header:

```
Authorization: Bearer $ANTHROPIC_API_KEY
```